**I'd like to try the transparency log consistency endpoint from a shell before writing any code. Which headers and query string does it need?**

Send a GET with `from` in the query string, your Compliance API key in `x-api-key`, and an `anthropic-version` header. This curl command asks the Access Transparency log (beta) to prove that it extends a checkpoint of tree size 1180:

```bash
curl --fail-with-body -sS -G \
  "https://api.anthropic.com/v1/compliance/transparency_log/consistency" \
  --data-urlencode "from=1180" \
  -H "x-api-key: $ANTHROPIC_COMPLIANCE_ACCESS_KEY" \
  -H "anthropic-version: 2026-10-21"
```

Replace `1180` with the tree size of the signed checkpoint you saved. The key and scope are the same ones you use for the Activity Feed. If every transparency log endpoint answers `404`, your log may not exist yet: it is created when the first Access Transparency event is recorded after enablement.